**`ValueError`, `AnthropicError` and `ArgumentError` for an oversized `max_tokens`**

`ValueError` is what the Claude Python SDK raises when `max_tokens` exceeds 21,333 on a request that doesn't stream. The other SDKs respond as follows:

- TypeScript raises `AnthropicError`.
- Ruby raises `ArgumentError`.
- Go and Rust give an error.
- C#, Java, PHP and the CLI raise nothing for the models in the Claude models list; the request keeps running until its timeout.